**My shell script for Claude Managed Agents repeats the same four `-H` lines in every curl call. Can that be tidied up?**

Put them in a bash array once and expand the array wherever you call the API. The array holds the content type, your API key, the API version and the Managed Agents beta header:

```bash
export ANTHROPIC_API_KEY="your-api-key"

HEADERS=(
  -H "Content-Type: application/json"
  -H "x-api-key: $ANTHROPIC_API_KEY"
  -H "anthropic-version: 2026-10-21"
  -H "anthropic-beta: managed-agents-2026-04-01"
)

curl -X POST https://api.anthropic.com/v1/sessions \
  "${HEADERS[@]}" \
  -d '{
    "agent": "agent_abc123",
    "environment_id": "env_abc123",
    "async_tools": { "type": "enabled" }
  }'
```

Write the expansion exactly as `"${HEADERS[@]}"`, quotes included. Each later curl call in the script, whether it creates an environment, an agent or a session, then needs only that one line for its headers.